A team running a warehouse inventory agent rewrites its system prompt on every turn to insert the latest stock totals. It also drops tools that seem unneeded and tidies up older messages. Partway through conversations, the Claude Messages API sometimes returns a 400 error.

These edits are a likely cause. Once a request has been sent, its `system` field, its `tools` and its messages should stay unchanged for the rest of that conversation. If they change, sending `thinking` blocks back to a model with preserved thinking can produce a 400 error.

The team can't solve this by altering those blocks, because during tool use `thinking` and `tool_use` blocks must be returned as they came. The fix is to leave earlier parts alone and only add to the history. Each turn appends the response's unchanged `content` as an `assistant` message, then a new `user` message, which can hold the fresh totals.